# Five mistaken beliefs about plugin events

Each belief below concerns the Compliance API Activity Feed of a Claude Enterprise organization that manages plugins with the Plugins API.

**"Every download is logged."** The event `claude_plugin_archive_accessed` covers one case, the download of a member-owned plugin's archive, and even there a record is not guaranteed. No other read through the Plugins API is recorded, so listing plugins or looking up a version leaves nothing behind.

**"Each affected plugin reports an access change."** An installation setting controls who can use a plugin. Changing a marketplace's default installation setting alters the organization-wide value of every plugin that inherits the default, but it records one `marketplace_updated` event and nothing per plugin.

**"I can join every event on the plugin's `id`."** `plugin_installation_preference_updated`, emitted when an installation setting is set or removed, gives the plugin's `name` and `marketplace_id` in place of its `id`.

**"Sharing events have plugin in their names."** A filter on `claude_plugin_` misses them. A share given in claude.ai shows up as `role_assignment_granted`, and a share withdrawn there shows up as `role_assignment_revoked`.

**"A scan event means the version passed, and silence means it is still running."** `claude_plugin_security_scan_completed` is emitted for any content scan that ends with `status: completed`, regardless of its `assessment`. A scan that ends `errored` emits no event, so silence has more than one explanation. The event's `plugin_version` is not a version ID, and nothing on a Plugins API plugin version corresponds to it.